**Design note: sweeping effective settings across linked organizations**

A job that collects enforced settings through the Claude Compliance API works one organization at a time, because `GET /v1/compliance/organizations/{org_uuid}/settings` describes a single target. A parent organization has linked organizations beneath it, and only those are valid targets. The job should never pass the parent's own ID.

**Choosing targets.** Take the `uuid` values from `GET /v1/compliance/organizations` and request settings for each, using a Compliance Access Key with `read:compliance_org_data`.

**Interpreting 404s.** The job must not log a 404 as "organization does not exist". The same response covers an unknown organization, an ID that fails UUID validation, an organization outside the parent's tree, and a parent that lacks access to the endpoint. One pattern does deserve its own alert: 404 on every request. The settings endpoint is enabled for each parent organization separately from the rest of the Compliance API, so the alert should direct the operator to the Anthropic representative.

**Storing the key list.** Every response includes an `api_keys` array. It enumerates all Compliance Access Keys configured for the parent, which makes it identical across linked organizations, so the job can store it once per run. If the job authenticates with a key for one organization, the array is limited to that organization's keys and should be labeled as such.

**Recording time.** Responses show the state at the instant of reading and the endpoint keeps no snapshots, so the job should save its own read time next to each result. Questions about who altered a setting belong to the Activity Feed, where changes to most of these settings are recorded as events.